**Q: I assumed the customer page in the Zoom plugin's co-browsing example pulls the Cobrowse SDK in as an npm package. Is that how it's loaded?**

It isn't. The example `support.html` page in the customer support co-browsing guide of the Zoom plugin (anthropics/knowledge-work-plugins) uses an inline loader snippet that injects a script from Zoom's servers. The script URL includes your SDK key, held in the constant `ZOOM_SDK_KEY`, and ends in `2.13.2`. The snippet sets up the global `ZoomCobrowseSDK`, which the rest of the page calls.

```javascript
const ZOOM_SDK_KEY = 'YOUR_SDK_KEY';

(function(r, a, b, f, c, d) {
  r[f] = r[f] || { init: function() { r.ZoomCobrowseSDKInitArgs = arguments }};
  var fragment = a.createDocumentFragment();
  function loadJs(url) {
    c = a.createElement(b);
    d = a.getElementsByTagName(b)[0];
    c["async"] = false;
    c.src = url;
    fragment.appendChild(c);
  }
  loadJs(`https://us01-zcb.zoom.us/static/resource/sdk/${ZOOM_SDK_KEY}/js/2.13.2`);
  d.parentNode.insertBefore(fragment, d);
})(window, document, "script", "ZoomCobrowseSDK");
```